A progress poller at a wine-auction catalog company checks every few minutes whether a bulk description job has finished. The developer now wants the same script to fetch the finished text, and he starts drafting a request for extra download rights.

He can drop the request. In Claude Models on Google Cloud (Anthropic managed), one `get` permission authorizes both a resource's metadata and its content:

```
messageBatches.get
  GET /v1/messages/batches/{message_batch_id}
  GET /v1/messages/batches/{message_batch_id}/results

files.get
  GET /v1/files/{file_id}
  GET /v1/files/{file_id}/content
```

A script that can read a message batch's metadata already holds `messageBatches.get`, so it is authorized to download the results too. Files work the same way under `files.get`.

All three predefined roles carry both permissions: `roles/claude.admin`, `roles/claude.user` and `roles/claude.viewer`. Anyone granted Claude Viewer to watch job status can therefore also read what those jobs produced and download file content.